**`BetaManagedAgentsAlwaysAllowPolicy.builder().build()`**

`BetaManagedAgentsAlwaysAllowPolicy.builder().build()` creates the always-allow policy object for beta Managed Agents in Claude Java SDK v3 (API version `2026-10-21`). The builder needs no setter calls, because the one-value `type` is filled in automatically and nothing else is required.

```java
BetaManagedAgentsAlwaysAllowPolicy policy =
    BetaManagedAgentsAlwaysAllowPolicy.builder().build();
```

Any class in this position loses its `of(type)` factory, and unions that contain it lose the overload that took the enum, for instance `ofAlwaysAllow(type)`.